The video pattern in the partner-built Zoom plugin's Android Contact Center examples (anthropics/knowledge-work-plugins) gets the video service, initializes it with a `ZoomCCItem` of type `ZoomCCIInterfaceType.VIDEO`, sets three video options, adds a `ZoomCCVideoListener`, and calls `fetchUI()`. Unlike the chat pattern in the same file, it never calls `login()`.

```kotlin
val service = ZoomCCInterface.getZoomCCVideoService()
service.init(
    ZoomCCItem(
        entryId = videoEntryId,
        sdkType = ZoomCCIInterfaceType.VIDEO,
        serverType = CCServerType.CCServerWWW
    )
)
service.setVideoPreviewOption(VideoPreviewOption.ZmCCVideoPreviewOptionDefault)
service.setAutoJoinWhenVideoCreated(false)
service.setUseBackwardFacingCameraByDefault(false)
service.addListener(object : ZoomCCVideoListener {})
service.fetchUI()
```